A technical writer is preparing an internal summary of what Anthropic once planned for its GitHub integration, and he notices that some lines in the plan are crossed out. He wants an accurate count. The Claude Code GitHub Action roadmap, ROADMAP.md in anthropics/claude-code-action, listed eight items under the heading "Path to 1.0".

Two of the eight are struck through: the ability to see GitHub Action CI results, and support for triggering @claude from bot users. The six that are not struck through are cross-repo support, the ability to modify workflow files, support for `workflow_dispatch` and `repository_dispatch` events, the ability to disable commit signing, better code review behavior, and customizable base prompts. His summary should also note that the roadmap was written during the beta and that its items are not necessarily in priority order.